**Click path, please: blank agent to first message in the self-hosted Claude Managed Agents console.**

After you sign in to the console on your server:

1. Select **Agents** in the sidebar and click **Create agent**.
2. Choose a starting point, such as **Blank agent**, and enter a name.
3. Click **Create agent**, which opens the agent's page.
4. Click **Start session** on that page.
5. Select an environment and click **Create session**, which opens the session's page.
6. Type a message in the box at the bottom of the page and send it.

The page updates as the agent works. In step 5, choose an environment that a worker is polling, because a blank agent's built-in tools, such as `bash`, run on a worker.